**Redemption window of the fallback credit token**

The redemption window in Claude's fallback credit beta (`fallback-credit-2026-07-01`) is 5 minutes long. It limits how long a token from a refusal can be redeemed by a retry on a fallback model. A retry whose `usage.fallback_credit.status` came back `not_applied` has not necessarily lost the credit: fixing the failed check and resending inside the window often works. After the window closes, the API returns this message:

```text
fallback_credit_token: has expired; retry without it
```

From then on, the request has to be sent with no token.